`"adaptive"` is the sole `thinking.type` that nine models accept in the Claude Messages API: Claude Opus 5.6, Opus 5.5, Sonnet 5.6, Fable 5.2, Fable 5.1, Fable 5, Mythos 5.2, Mythos 5.1 and Mythos 5. In this mode Claude determines whether and how much to think. Omitting the `thinking` field on these models produces adaptive thinking as well. The remaining three types, `"disabled"`, `"enabled"` and `"between_tools"`, all come back as a 400 error.